The frontend-design skill, an example of custom instructions for Claude in Anthropic's November 19, 2025 article on creating Skills, addresses both spatial composition and backgrounds. For composition it calls for unexpected layouts: asymmetry, overlap, diagonal flow, grid-breaking elements, and either generous negative space or controlled density. For backgrounds it calls for atmosphere and depth instead of defaulting to solid colors, and it names gradient meshes, noise textures, geometric patterns, layered transparencies, dramatic shadows, decorative borders, custom cursors and grain overlays as forms to apply.